**One codebase, two destinations**

An application that calls both the hosted service and a self-hosted Claude Managed Agents server can't send identical betas to both for file work. Your server answers file requests with `400` when its files beta is missing, while the hosted service refuses that same beta when it's present. Choose by destination: attach `self-hosted-files-2026-12-09`, the beta for the preview Files API on self-hosted servers, only when the request goes to your server.